One day equals 86,400 seconds, which is the number to use for a PDF that should expire from the Claude Files API 24 hours after upload. That lifetime is fixed once set and is not a deletion guarantee. In Claude API Go SDK 1.65.0 or newer, without a beta header, the number reaches the `ExpiresInSeconds` field by way of `anthropic.Int`. The response supplies the file's `ID` and its `ExpiresAt` time.

```go
report, err := os.Open("report.pdf")
if err != nil {
    log.Fatal(err)
}
defer report.Close()

temporary, err := client.Files.Upload(ctx, anthropic.FileUploadParams{
    File:             anthropic.File(report, "report.pdf", "application/pdf"),
    ExpiresInSeconds: anthropic.Int(86400),
})
if err != nil {
    log.Fatal(err)
}
fmt.Println(temporary.ID, temporary.ExpiresAt)
```